An open-source maintainer wants to adapt some example code for controlling agents' network access into her own project. Before copying files, she needs to know under what terms the code is offered and whether every file shares them.

The openshell-policy quickstart, in Anthropic's claude-quickstarts repository, is MIT-licensed like the rest of that repository, with the terms in the `LICENSE` file. Not everything in the directory is MIT, though. It includes NVIDIA OpenShell material that stays under the Apache License 2.0, and the `NOTICE` file records this.

Two parts are marked Apache-2.0 in the project's layout: OpenShell's protocol files in `third_party/openshell/proto/`, from which the gRPC client is generated, and OpenShell's policy advisor guide in `openshell-skills/`, which is part of the sandbox image. She should read both `LICENSE` and `NOTICE` to see which license covers each file she takes.